Large Excel files get two dedicated openpyxl options in Python code: reading is done with `read_only=True`, and writing with `write_only=True`. Addressing cells by number needs care as well, because the indices are 1-based and cell A1 is row=1, column=1. Both points are guidance from the "Working with openpyxl" best practices of the xlsx skill, which the agent in the excel-demo of anthropics/claude-agent-sdk-demos has access to.